The contact-import skill, part of the Juniper Square plugin for Claude, imports a list of people into the Juniper Square CRM without creating duplicates. It can read a conference list, a CSV, a spreadsheet, a Preqin export or a pasted table. Every row that it reads is matched against the contacts that already exist in the CRM.